**Instruction files that Claude Tag loads from a repository**

`CLAUDE.md`, `.claude/CLAUDE.md`, and `.claude/rules/*.md` are the instruction files Claude Tag picks up from a GitHub repository. After Claude clones the repository into a session, which is the work tied to one Slack thread, these files load on the next turn. Their guidance therefore takes effect without anyone prompting Claude to read them.